**Product detail and total revenue in QuickBooks**

Anthropic's Small Business plugin keeps a shared file of known QuickBooks connector problems, `small-business/shared/quickbooks-report-traps.md` in the anthropics/knowledge-work-plugins repository. Trap 5 in that file concerns the tool `qbo_accounting_get_sales_by_product_summary`, which breaks sales down by product. The file warns that this breakdown may account for only a fraction of revenue. Income booked without product detail, such as deposits, journal entries and café takings, does not appear in any product-level view.

The file's example shows how large the gap can be. The product report returned a single product, Wholesale Coffee, at USD 36,587.65, while the profit-and-loss report (P&L) for the same quarter showed USD 971,794.04 of income. The product view therefore covered 3.8% of the business, and nothing in the payload said so. Its `% of Sales` field read `100.0%`, a figure that means 100% of the rows returned and not 100% of the company.

The rule given to the plugin's skills is to total a product breakdown and compare it with income for the same period before reasoning from it. If the breakdown covers materially less than the P&L, the skill states the share it covers ahead of its first conclusion. The file offers this wording:

> *"Product-level detail covers USD 36,588 of the quarter's USD 971,794 — about 4%. These rankings describe the wholesale line only, not the business."*

Skipping the check has consequences for later work. The file regards a margin analysis, a price recommendation or a board-facing "top products" section that rests on 4% of revenue, while implying it describes the whole company, as the same error as reporting a 100% gross margin.